Late on a Friday, a marketing company's IP specialist wants the Word file of a demand letter and types a bare "ok" at the warning box that appears first. That box is Step 7 of send mode in the cease-desist skill, part of the ip-legal plugin in Anthropic's claude-for-legal repository. The skill calls it the "loud gate," and it is headed "BEFORE THIS DRAFT GOES ANYWHERE."

The skill tells Claude to display the gate verbatim before presenting the draft in chat or writing the .docx. It says the user must engage with it and that "a blank acknowledgment is worse than no gate." Claude is told not to write the .docx or mark the draft as ready without explicit engagement, so the specialist needs to respond to the gate's confirmations to move forward.